A property-listing tool drafts home descriptions with Claude for both large brokerages and solo agents. Its developer notices that every call to the Claude API goes out under the tool's own organization, mixed in with the team's internal test prompts, and she wants Anthropic to see which requests come from whom.

Claude Platform handles this with user profiles. A user profile lets Anthropic tell one end customer's requests apart from the organization's own requests and from other customers' requests. An end customer is someone who uses Claude through your product or platform, and it can be a person, like the solo agent, or a company, like the brokerage.

She creates a profile once for each end customer with `POST /v1/user_profiles` and sends the returned ID on every request made for that customer. Her team's own usage needs no profile.